Pinning or following the newest upload: a Claude Messages API request that uses a custom Agent Skill does one or the other. To pin in the Python SDK, keep the result of `client.skills.versions.create` as `new_version` and send `new_version.id`. To follow, send `"latest"`. Both forms need the `code_execution_20250825` tool, and both values go in the Skill entry's `version` field.

```python
tools = [{"type": "code_execution_20250825", "name": "code_execution"}]

pinned = {"skills": [{"type": "custom", "skill_id": "skill_01AbCdEfGhIjKlMnOpQrStUv", "version": new_version.id}]}
newest = {"skills": [{"type": "custom", "skill_id": "skill_01AbCdEfGhIjKlMnOpQrStUv", "version": "latest"}]}
```

Pass either dictionary as `container` to `client.messages.create`.